`Metric` is the object type that describes one grading criterion in hillclimb/v2, the schema of the `state.json` file from which the hillclimb renderer builds `report.html`. Each entry of the required top-level `metrics` array is a `Metric` with up to five fields:

```ts
{
  id:     string,
  label?: string,
  kind:   "binary" | "float" | "judge",
  scale?: number,
  better?: "higher" | "lower",
}
```

The field marked required is `id`. Its value is the key under which the criterion's results appear in `scores{}`, so the two spellings have to agree.